**Q: I exported Summary from Claude for Government Analytics twice, once with 24 hours and once with 90 days selected. Usage totals changed, but the credit numbers are identical. Did the export break?**

It worked as designed. CSV exports from the **Download** menu on the **Analytics** page follow the view and the time window you have selected, and the **Summary** file holds the usage totals for that window. Credit figures are the exception: any that appear in **Summary** are the account's latest, whichever window you pick. Treat them as the account's position at export time, and don't report them as the credit figures for the selected window.